Two developers are building a language-tutoring chatbot, and one wants to paste a request trace into their team chat so the other can help with a failing call. She has drafted a small find-and-replace script to blank out her API key first, because she assumes a full header dump will contain it.

The `ant` CLI for the Claude API already handles this. Its `--debug` flag prints the exact HTTP request and response to stderr, and it redacts API keys in that output. The CLI sends the key in the `Authorization` header, and the trace shows a placeholder where the secret would be.

```bash
ant --debug beta:agents list
```

```text
Authorization: Bearer <REDACTED>
```

She can still see that the header was sent and that it uses the Bearer scheme. The trace also includes request and response bodies, so the prompt text of a call appears in it.